**The VM service account that reads Google Cloud Secret Manager**

The attached service account is the identity that Claude Code's self-hosted Agent Proxy uses on a VM to read Google Cloud Secret Manager, unless a credential file names another. Grant the identity the Secret Manager Secret Accessor role on those secrets alone, and give the VM the `cloud-platform` scope. Any process on the VM can use that identity, so for `gcp-secretmanager:` material (secrets file entries that point at Secret Manager), grant it nothing else.